"We're out of time, so is it even worth uploading?" The message comes from a reviewer at a wedding-seating planner who finished investigating flagged messages on the final day allowed. He has heard that Anthropic can take a day to pick up a file, which would push the read past the limit.

He should upload now. Under Enterprise Frontier Safeguards, in beta on Claude Platform, a team has 7 calendar days to respond to a Safety Case, Anthropic's request to investigate a set of messages. What counts is when the response file is written to `review-responses/<case_id>.json` (an Amazon S3 path; Google Cloud Storage adds `<organization ID>/` in front). A file written on day 7 is on time even when Anthropic's scheduled check reads it afterward. The file must be valid, though, and Anthropic doesn't report invalid ones, so he should check it against the rules first.